**`anthropic.provider` and `anthropic.custom_base_url`**

`anthropic.provider` is a Claude Code OpenTelemetry attribute naming the API provider, such as `firstParty` for the Anthropic API, `bedrock`, `vertex`, `foundry`, or `gateway` for a Claude apps gateway. Sessions on a Claude apps gateway, or on another gateway at `ANTHROPIC_BASE_URL`, can report `firstParty` instead. `anthropic.custom_base_url` separates them from Anthropic API sessions: it is `true` when a Claude apps gateway, `ANTHROPIC_BASE_URL` or a provider's base URL variable sends requests somewhere other than the provider's own service, and `false` otherwise. Both attributes require v2.1.317 or later and are included when available.